**If I take over control of port 8400 on our self-hosted Claude Managed Agents servers, which traffic must my policies let in?**

When enabling the egress gateway on Kubernetes, the server chart adds a policy that opens API port 8400 to every source. To keep your own limit, add this in `cma-server-values.yaml`:

```yaml
egressGateway:
  ownAPIPortPolicy: true
```

Your policies must then admit three groups on port 8400:

- Your clients or load balancer
- Sandboxes and the dispatcher in the `cma` namespace
- Pods labeled `anthropic.com/role: environment` in the `cma-server` namespace

Metrics access becomes your job too. With this setting, allow any Prometheus scraper on port 9464 in your own policies, and don't set `scraper.namespace`.